**How do I tell whether a laptop is signed in to Claude Code with our Enterprise account? We're getting ready for the HIPAA configuration.**

Open a terminal on that laptop, run `claude`, and type `/status` at the prompt. On the **Status** tab, look for two lines, `Login method` and `Organization`. They show up when the session is signed in with a claude.ai account. If that account is a Claude Enterprise account, `Login method` reads `Claude Enterprise account` and `Organization` names your organization.

This matters because the HIPAA configuration, an organization setting on Claude Enterprise plans for organizations with a Business Associate Agreement (BAA), takes effect only when a developer signs in with a Claude Enterprise account and Claude Code connects directly to the Claude API.